A backend engineer building a Model Context Protocol (MCP) server thinks the protocol should handle one kind of message differently. Because the change would affect everyone, he reasons that the group in charge of project rules should write and approve it.

The MCP Governance Working Group is not the route for his idea. Specification authorship is out of its scope, and the group never owns specification sections. Protocol changes go through the SEP process and the relevant spec-producing Working Group, so he should take his proposal there. The Governance Working Group has one related power: it may sponsor a SEP that changes a governance process. If the engineer later concluded that the project's way of making decisions needed to change, as opposed to the protocol itself, that proposal would be one the Governance Working Group could sponsor.